A theater box office assistant on `claude-opus-5-6` lets Claude find its tools by pattern matching. The developer wants to try plain-language lookups and wonders whether her tool definitions need rewriting, since details such as "wheelchair seating" appear only in argument descriptions.

Both variants of the Claude API's tool search tool read the same four fields: tool names, tool descriptions, argument names and argument descriptions. Text in an argument description is therefore searchable either way. The difference lies in what Claude sends: a Python `re.search()` pattern for regex, a natural language query for BM25. To switch, she replaces this entry in `tools`:

```json
{ "type": "tool_search_tool_regex_20251119", "name": "tool_search_tool_regex" }
```

with this one:

```json
{ "type": "tool_search_tool_bm25_20251119", "name": "tool_search_tool_bm25" }
```

Regex patterns are capped at 200 characters and BM25 queries at 500. Both variants are available on Claude 4.5 and later models.